"The Future of AI at Work: Introducing Cowork", an Anthropic webinar, places Cowork as the third step in what it calls the Chat → Code → Cowork evolution. In Anthropic's framing, Chat changed how people get answers, and Claude Code transformed how developers build software. Cowork follows these two and, in the company's words, "brings that same execution power to everyone." The webinar uses this sequence to cover why Cowork exists and what problem it solves.